Whenever the environment secret changes, Viktor schedules downtime to restart the orchestrator of his Claude Code self-hosted runner. He also digs through logs each time a Linux runner goes quiet and stops picking up work.

Claude Code 2.1.347 (December 14, 2026) addressed both chores. It added secret rotation without a restart: the orchestrator picks up a new secret from the file given to `--environment-secret-file`. Viktor puts the new secret in that file and leaves the orchestrator running.

For the quiet runner, the release added two fields, `connected` and `last_error`, to this health endpoint, and they show why a runner isn't polling:

```
GET /healthz
```

It also added a log warning and two `/metrics` gauges for low memory on Linux, which Viktor can watch on his monitoring dashboard.